The Markdown body of `agent.md` holds the standing instructions of Field monitor, a Claude Managed Agents quickstart: where to search, how to cluster findings, what counts as signal, and that the digest goes to Notion. The text that triggers a run is not in that file. It belongs to the deployment, as a `user.message` under `initial_events`:

```yaml
initial_events:
  - type: user.message
    content:
      - type: text
        text: |-
          Run your scan for the past 7 days and write this week's digest.
```